Setting `ANTHROPIC_IDENTITY_TOKEN_FILE` to a file path tells an Anthropic SDK where to read the token for each Workload Identity Federation exchange. It is the route for SPIFFE workloads that call the Claude API from a language other than Python or Go. The file must contain a JWT-SVID, the workload's signed SPIFFE token, fetched either with the runtime's SPIFFE Workload API client or by running `spire-agent api fetch jwt`. In Java, the file is the method to use, because the Java SDK doesn't accept a token provider.